A museum's software contractor, Ingrid, is building a research helper for curators. It has to look at photos of objects, read scanned catalogues, and point back to the passages behind its answers. She can already send plain text to the Claude API and wants to learn what else it handles.

Her next stop is the "Features of Claude" module in the Claude Academy course "Building with the Claude API". The lessons on image support, PDF support and citations match her three needs. The module opens with extended thinking, gives three lessons to prompt caching ("Prompt caching", "Rules of prompt caching" and "Prompt caching in action"), and finishes its teaching with "Code execution and the Files API". Ingrid can then check herself with "Quiz on features of Claude", a 5-minute quiz that is the fifth of the course's eight.